**Decision guide: whether to use the Booking.com plugin in Claude**

Three questions help a traveller decide about the Booking.com plugin, which is listed in the Claude marketplace on claude.com.

**Is the job finding somewhere to stay?** The plugin covers accommodation. Its listing presents it as a way to search, compare and find a stay, such as a hotel or a home, directly in Claude. If that describes the need, the plugin is a candidate.

**Can the wish be put into words and then narrowed?** By the listing's account, the user starts by asking for a stay in a prompt, and a pet-friendly beach house in Miami is one of the examples it gives. The listing adds that users can filter by what they care about most, and it names price, ratings and facilities among the criteria. These descriptions are the listing's own claims about the plugin. A traveller with a fixed budget would look to the price filter, while one who wants particular amenities would look to the facilities filter.

**Is the developer trusted?** The listing makes this a condition of use, telling users to use only plugins from developers they trust. It gives its reasons: the tools that developers make available are not under Anthropic's control, and Anthropic is unable to verify either that those tools will work as intended or that they won't change.

When all three answers are yes, the next step is the "Add to Claude" button on the Booking.com listing. When the answer to the third question is no, the listing's warning advises against using the plugin.